Content QA in the `pptx` skill of Anthropic's anthropics/skills repository uses `slide_text.py`, a script that outputs slide text as markdown, to look for missing content, typos and wrong order:

```bash
python scripts/slide_text.py output.pptx
```

For decks built from templates, Claude also searches that output for leftover placeholder text:

```bash
python scripts/slide_text.py output.pptx | grep -iE "\bx{3,}\b|lorem|ipsum|\bTODO|\[insert|this.*(page|slide).*layout"
```

Any matches must be fixed before success is declared.